Most questions to a genealogy research helper are simple, but tangled family records call for more work from Claude. The developer turns the intensity up for those turns and notices that long sessions sometimes lose their reused history.

The setting involved is `output_config.effort` on the Claude API, and it interacts with prompt caching, which stores the request prefix across `tools`, `system` and `messages`. A changed effort value can invalidate cached message blocks, and on some models the tools and system caches too. Two cases are safe. Explicitly setting effort to the model's default equals omitting it and invalidates nothing. On models that support per-message effort, carrying the change in a `role: "system"` message inside `messages` leaves the cached prefix intact. If the helper's model supports per-message effort, that message is the way to raise effort mid-session.